**Q: What happens to a session transcript in Claude Managed Agents after the work finishes? And where does ZDR fit in?**

The transcript stays. Sessions in Claude Managed Agents (beta) are stateful resources, and their transcripts persist until you delete them. If you want one gone, deleting it is your job.

As for ZDR (zero data retention), Claude Managed Agents is not eligible. There is a single exception: self-hosted Managed Agents under Legacy ZDR. Both parts of that condition matter, since the exception covers the self-hosted form and applies under Legacy ZDR specifically. Any other Managed Agents setup should be treated as outside ZDR.